A food-delivery company rotates the credentials that its Claude organization uses to export telemetry to an observability platform. The engineer applies the change in Terraform with a service account key scoped to the organization. Later he revokes the old credentials, and the exports stop.

With the Anthropic Terraform provider on the Claude API, if an apply replaces the credentials of an OpenTelemetry destination (`anthropic_telemetry_destination`) and the API refuses the key, the destination keeps its old credentials. Its exports stop once the observability platform revokes them, which explains the delayed outage.

An organization-scoped personal or service account key is the wrong credential for this change. To change OpenTelemetry destinations, workspace members or external keys, the provider block should have a credential with `org:admin`: a federation profile whose rule has that scope, or a login with `--scope org:admin`. He should apply the rotation again with one of those.